Enabling workflows first and tidying tool names afterward is an order that fails for some Claude Managed Agents (beta) agents. For these agents, the only acceptable update is one that sends `tools` free of a particular prefix, so the rename or removal of the offending tool belongs in the very request that switches dynamic workflows on. The agents affected are those with a custom tool whose name begins with `ant__`.